Priya runs support for a bicycle manufacturer and wants Claude to answer mechanics' questions from the company's service manuals. Until now she has found the right paragraph by hand and pasted it in with each question. Retrieval-augmented generation (RAG) automates that work by finding the relevant passage and handing it to Claude with the question. The complete pipeline has seven steps:

1. Chunk the source documents.
2. Generate an embedding, a list of numbers representing the text, for each chunk.
3. Store the embeddings in a vector database.
4. Embed the user's query when a question arrives.
5. Find the most similar stored embeddings using cosine similarity.
6. Add the relevant chunks to a prompt together with the user's question.
7. Send the enhanced prompt to Claude for a response.

For Priya, steps 4 and 5 replace the manual search through the manuals.